For a prompt that can go straight into Claude or another tool, readable qualitative wording is used in place of a dump of raw values. This is how the prompt output works in a playground, a single-file HTML explorer with visual controls and a live preview. Such playgrounds, each with a one-click button for copying the prompt, are generated by the Playground plugin listed in the Claude marketplace.